Ravi runs infrastructure for a small startup. In a wide fullscreen terminal he asked Claude Code for a plan to reorganize his deployment scripts, expecting his files to stay as they were. The plan appeared in a side panel, and `git diff` showed that a script had already been modified.

His session uses the plan sidebar, available in Claude Code v2.1.346 or later when a session starts in fullscreen mode at 110 columns or wider. In such a session, running `/plan`, or asking in the terminal for a plan or for plan mode, does not change the permission mode. Claude may do anything the current mode permits while planning, edits included.

To get plan mode itself, where file-tool edits are usually blocked until approval (though shell commands can still change files), Ravi starts with:

```bash
claude --permission-mode plan
```